Traffic to a ticket-resale site spikes on concert days, so its platform team lets the number of agent servers grow and shrink automatically. During a rollback on Kubernetes, the team scaled those servers to zero, swapped in a restored database, and now needs only the server running.

Self-hosted Claude Managed Agents has a server chart that is separate from the sandbox chart. To start the old server without sandboxes, deploy only the server chart from the old archive's top directory:

```bash
helm upgrade cma-server kubernetes/server/chart --namespace cma-server -f cma-server-values.yaml --wait
```

This team has an exception to handle. With autoscaling, the usual `helm upgrade` doesn't start stopped servers. The team has to follow the separate two-step procedure for autoscaled servers to start them. The sandbox chart stays undeployed for now, so that the restored records can be corrected first.